Nobody at the online bookstore remembered approving anything, yet the company's single sign-on item for Claude showed a rating in the developer's internal security view. He went looking for the colleague who had graded it.

There may be no such colleague. On the Security posture page in claude.ai, which rates an organization's settings against Anthropic's recommendations, `sso_enabled` is an automatic control. Its result comes from an automatic check of the current value (`current_value`) against the recommended value (`desired_state`).

One exception matters for his view. The check decides the result unless an attestation, meaning a person's recorded statement about the control, is in effect. To see whether a person has stepped in, he can read the Compliance API Activity Feed, which records an activity when someone attests to a control, changes an attestation, or clears one.